Under some Claude Code MCP allowlists, a stdio server can run any command at all so long as it is called `github`. An HTTP server carrying that name passes as well. Nothing about the command is examined, since the list holds no `serverCommand` entries to compare against, and with no `serverUrl` entries the address isn't examined either. That is the behavior of an `allowedMcpServers` list built only from `serverName` entries:

```json
[{ "serverName": "github" }, { "serverName": "internal-tool" }]
```